A bookkeeping helper for freelancers was set up with nothing more than a model name. Now its developer wants to tune how the model runs, and he searches the agent's top-level fields for such switches without luck.

They live inside `model`. On `client.beta.agents.create` in Claude Managed Agents (beta), that parameter accepts two shapes. A bare string such as `model="claude-opus-5-6"` selects the model at `standard` speed. The full config object holds `id` plus `speed`, `effort` and `inference_geo`:

```python
model={"id": "claude-opus-5-5", "speed": "fast"}
model={"id": "claude-opus-5-6", "effort": "high"}
model={"id": "claude-opus-5-6", "inference_geo": "us"}
```

Fast speed is limited by model. In Managed Agents it works on Claude Opus 5.5 (Claude API and Claude Models on Google Cloud (Anthropic managed)) and Claude Opus 5 (Claude API only); on Opus 4.7 or Opus 4.8 it returns an error.